Phishing aimed at people and AI agents is the problem addressed, according to its Claude Marketplace listing, by the agentic social engineering defense platform Doppel. Other listings in the same marketplace cover neighboring needs. Securing agents "from the data layer up" is the claim made for Cyera. Discovering, securing, and managing AI clients across an enterprise is the stated role of Runlayer. Secure building, deployment, and operationalization of AI software, with enterprise-wide visibility and control, is claimed for Tines 3B.